The stakeholder-summary skill, which turns contract reviews into short business summaries in the commercial-legal plugin of Anthropic's claude-for-legal repository, has a matter-context check. It tells Claude to look at `## Matter workspaces` in the practice-level CLAUDE.md. If `Enabled` is `✗`, the default for in-house users, the skill works from practice-level context and the matter machinery stays invisible. If workspaces are enabled and no matter is active, Claude asks which matter the summary is for and offers two options: run `/commercial-legal:matter-workspace switch <slug>` or say `practice-level`.